# iMessage Constraints Compared With the Claude Code Plugin's Responses

The Claude Code iMessage plugin reads messages from `chat.db`, the Mac's Messages database, and sends them through AppleScript. Several parts of its design follow from what those two routes and Messages.app do or do not provide.

| Constraint | What the plugin does |
| --- | --- |
| AppleScript can send messages, but tapbacks, edits and thread replies require private API. | Delivery options are limited, and the channel has no `ackReaction` or `replyToMode` setting. |
| The `@Name` highlight in a group is styling only, and `chat.db` holds no marker for it. | Under the default `requireMention: true`, only a regex match in `mentionPatterns` triggers the assistant. |
| Chat GUIDs, the `iMessage;+;chat…` keys for groups, are not exposed in Messages.app. | They appear as `chat_id` in `chat_messages` tool output and in the server's stderr log when it drops a group message. |
| Your input and the server's replies are both stored as from-me. | The server matches against recently sent text held for a 15-second window. |

The mention row carries a warning. Set at least one pattern before opting a group in, or no message there will ever match. The from-me row concerns self-chat, which the server recognizes from addresses it reads at boot out of `message.account` and `chat.last_addressed_handle`.

Length is one limit iMessage does not impose. It has no cap, so the plugin splits text only for readability. `textChunkLimit`, which defaults to 10000, is the split threshold. `chunkMode` picks the strategy: `length` cuts exactly at the limit, while `newline` prefers paragraph boundaries.